No provider's ready-made browser driver suits a municipal parking-permit assistant, so its developer must write one and wants to know how small a starting point can be.

Anthropic's advanced example for the browser toolset, in beta in the Python and TypeScript SDKs, is a driver called `MyBrowser` that subclasses `BetaAbstractBrowserToolset20260801`. It implements three members, meaning browser actions that Claude can call: `navigate`, `screenshot` and `left_click`. It also implements `_browser_state` (`browserState` in TypeScript), the report of open tabs and changes that no driver can omit. Unimplemented members are sent to the API as disabled.

```python
class MyBrowser(BetaAbstractBrowserToolset20260801):
    def __init__(self, backend, **options):
        super().__init__(**options)
        self.backend = backend
```

Two pieces need the developer's own work. `backend` is a stand-in for a wrapper that the developer writes around a browser automation library such as Playwright. The URL policy that accompanies `MyBrowser` is an illustration only.